**Is .skill some special binary format of its own?**

No. A .skill file is a zip file that carries a .skill extension. That is how the skill-creator skill, in the financial-analysis plugin of Anthropic's anthropics/financial-services repository, describes the output of its `package_skill.py` script. When a skill passes the script's validation, the script creates this zip archive and names it after the skill, as in `my-skill.skill`. Inside are all of the skill's files, with the proper directory structure maintained, and this archive is the distributable form of the skill that gets shared with the user.